Fail-on-any and worst-case aggregation are ways of combining per-case scores in a Claude Platform eval when the behaviour of interest is rare and high-stakes, such as data deletion or an irreversible action. They reflect what matters there better than a mean does, because a mean gets diluted by the many easy cases. The mean remains the right choice for measuring typical-case quality. The rule is that the aggregation method follows the question that the eval is meant to answer.